Replies in Claude Code keep hanging partway for Owen, but only at the office, where traffic passes through a corporate proxy. The network team tells him the proxy doesn't finish relaying compressed responses.

Claude Code can ask for model responses without compression. Setting `CLAUDE_CODE_DISABLE_RESPONSE_COMPRESSION` to `1` does that, and it exists for a proxy that leaves compressed responses unfinished.

```bash
export CLAUDE_CODE_DISABLE_RESPONSE_COMPRESSION=1
claude
```

Owen adds the `export` line to `~/.zshrc` so every session gets it. His first idea, checking it into the repository's settings, would not have worked, because Claude Code ignores this variable in project and local settings.

The variable needs Claude Code v2.1.331 or later. It is not recommended for self-hosted runners or for Remote Control, so Owen keeps it to his ordinary local sessions.